"Connect and use PlayMCP servers in your toolbox" is the short description attached to one entry in the Claude marketplace on claude.com. Someone who wants to bring those MCP servers into use with Claude will find an "Add to Claude" option on the same page, and following it opens a new tab. The entry that carries this description and this option is named PlayMCP.